To limit which remote machines Claude Desktop's SSH sessions can reach, an administrator supplies a list of patterns, and a host's resolved hostname has to match one of them. Project and user settings can't carry this list, since only managed settings are read for it. Where server-managed settings are in use, an identical list goes both there and on the computer. The key for it is `sshHostAllowlist`.